An instruction written about one item gets applied to that item alone, and a request that was never stated goes unperformed. Developers who see this pattern are observing the literal instruction following of Claude Opus 4.8, which neither quietly extends an instruction across items nor guesses at unstated asks. The literalism shows most when the effort parameter, which tunes intelligence against token spend, is set to a lower level.